AdWhispr Ads, an ad research and campaign plugin for Claude, includes a free tier and leaves the user with no API keys to manage. Its marketplace listing offers two prompts to try. One is a research question: "Who has the best ads in my niche?" The other is a launch request: "Launch a Google Search campaign for my store at $20/day."